**An automatic decision on whether to pay for more**

Diego builds a supervisor service for a publisher's content agents. When an agent runs out of its allowed spend, the service should top up priority jobs and leave the rest waiting.

In Claude Managed Agents, a session budget (beta `managed-agents-2026-04-01`) pauses a session at its cap, and the `session.budget_reached` webhook reports that pause. It fires once when the session hits the cap, and its payload names the session. Diego's supervisor then chooses between raising the cap and letting the session stay paused with its files, tool state, and conversation intact.

For a priority job, this Python call (`anthropic>=0.121.0`) raises the cap to $5.00:

```python
client.beta.sessions.update(
    session_id,  # the session named in the webhook payload
    budget={"type": "limit", "max_list_cost": {"currency": "USD", "amount": "500"}},
    betas=["managed-agents-2026-04-01"],
)
```

The new cap must exceed the list cost already consumed. The session then resumes its interrupted turn without a follow-up message.